**The Transcript file as a source of a Managed Agents session ID**

A Transcript file, which Anthropic writes to a workspace's Case bucket, is the fallback for finding a session ID on Claude Platform. Normally, when a Safety Case flags a message from a session on Anthropic's Claude Managed Agents service, you read the message with the beta Safety Cases API and take the session's ID from `details.content`, the same way you would from a Transcript file. Some of these messages return a 404 error, and for them the file in the Case bucket supplies the ID.